What counts as a project decision in the Model Context Protocol (MCP) community, who ratifies it, and where is it written down? Defining those answers across meeting notes, GitHub Discussions and the SEP record falls within the scope of the MCP Governance Working Group. The group tracks this work as the decision-recording convention. Sarah Novotny champions the item, which is aimed at 2027-01-31 and which the charter shows as still in Planning.